The security lead at a game studio has a clean vulnerability report from before last spring's launch and is asked whether the code is still covered. Anthropic's AI-native SDLC playbook (August 21, 2026) argues that such a report ages. A security scan is a point-in-time statement about a codebase under a particular model, and both halves go stale: the code changes every week, and each model generation finds vulnerabilities the previous one missed.

In the traditional pattern, scanning is an event launched before a release or an audit, and code written in between is covered only by whatever PR review caught. The playbook recommends running scans on a schedule, with no human in the invocation path, and sending the findings through the same gates as any other change. A fix that fits in one PR goes through the review gate, and anything larger becomes an `intent.md` planning document.